The workflow for fine-tuning Claude on legal summarization, meaning training it on your own custom data, follows this order:

1. Identify errors by collecting inadequate summaries.
2. Curate a dataset of original legal documents with corrected summaries.
3. Perform fine-tuning, which retrains the model and adjusts its weights and parameters.
4. Improve iteratively by adding new examples where Claude underperforms.

Access to fine-tuning is currently provided only through Amazon Bedrock.